Scrolling up and down the Data retention page, a developer for a carpentry-estimates tool sees settings for one workspace but nowhere to register the AWS KMS key he just made.

On Claude Platform on AWS, customer-managed encryption keys (CMEK) are added under **Encryption keys** on that page of the Claude Console, after signing in through AWS. When that area is missing, selecting **Organization** in the dropdown menu at the top brings it up. Then:

1. Click **Add key** and type a **Display name**.
2. Choose the key in **KMS key ARN**. If the list doesn't show it, click **Enter ARN manually** and paste the ARN.
3. Click **Add**.

Picking from the list needs the optional `kms:ListKeys` and `kms:DescribeKey` permissions. Alias ARNs and multi-Region keys are rejected, and attaching the key to a workspace is a separate step.